Sonnet is the recommended default model in Claude Code, Anthropic's AI coding agent. It serves as the workhorse and is the right choice for most tasks: everyday feature work, bug fixes, tests, documentation, and code review. To select it, type `/model` in a Claude Code session and pick Sonnet. Opus and Haiku cover the heavier and lighter ends of the work.